A knitting-pattern assistant on Claude Haiku 5.5 slips a short note, "use metric needle sizes," into each new user turn and removes it before saving the turn. It also converts every response into its own chat classes and back. Neither step looks like rewriting history, yet earlier reasoning keeps going stale.

Both are indirect edits under preserved thinking, which Claude Haiku 5.5 has. A `thinking` block's `signature` records every message before it as it was sent, reminder included, so stripping the reminder later produces a different conversation. A lossy round trip through the app's own message types does the same whenever it drops or alters content on the way.

The Claude API compares what it receives against the `signature`. Keeping the reminder in the stored turn, and storing messages without loss, keeps the two in agreement.